**Glossary: Claude's Agentic Work on Spring.new**

Spring.new is a platform that builds business applications from natural language prompts, using Claude on Google Cloud's Vertex AI. The terms below follow Anthropic's customer story about the company, which describes Claude's role without naming a model version.

**Architecture Planning.** The creation of detailed blueprints for an application, with component flowcharts and data flows.

**Autonomous operation.** The way Claude works across Spring.new's application-building process. It gathers data, examines files and builds components based on user needs, acting autonomously throughout.

**Context Analysis.** Claude's examination of a prompt, together with the gathering of context from integrated sources like Google Sheets.

**Error Resolution.** The automatic identification and repair of application errors by Claude.

**Iterative Enhancement.** Refinement of an application by its user through natural language, during which Claude maintains the application's functionality.

**Multi-Integration Development.** The connection of an application to outside business tools.

**Reliable code generation and tool execution.** One of Spring.new's reasons for selecting Claude. In the company's evaluation, Claude consistently produced functional code for complex, multi-step development tasks and carried out tool calls accurately. CEO Amitay Gilboa named two qualities that mattered: the model's alignment to the user's input, and its stability when building code and executing tool calls.

Five of these entries, namely Context Analysis, Architecture Planning, Multi-Integration Development, Iterative Enhancement and Error Resolution, make up the list of ways in which Spring.new's platform draws on Claude's agentic capabilities.